For a home-renovation estimator written in Python, the developer needs working code that lets Claude look up current articles on a building material and then read them in full, with limits so that one question cannot trigger endless lookups.

On the Messages API, this takes two entries in `tools`: web search to find pages and web fetch to retrieve their full content. With the Anthropic Python SDK:

```python
client = anthropic.Anthropic()

response = client.messages.create(
    model="claude-opus-5-6",
    max_tokens=4096,
    messages=[
        {
            "role": "user",
            "content": "Find recent articles about cork flooring and analyze the most relevant one in detail",
        }
    ],
    tools=[
        {"type": "web_search_20250305", "name": "web_search", "max_uses": 3},
        {
            "type": "web_fetch_20250910",
            "name": "web_fetch",
            "max_uses": 5,
            "citations": {"enabled": True},
        },
    ],
)
print(response)
```

Each tool carries its own `max_uses`: three for search and five for fetch. The `citations` setting sits on the `web_fetch` entry.